A developer at an online grocer built a dashboard that sorts plugin problems by searching the message text for keywords. It miscounts whenever one plugin has two things wrong.

The marketplace validation report of the Plugins API (Claude Enterprise organizations only) gives every finding a stable code, which suits grouping better than message text. The report comes from `validate_repository` or `validate_archive` under `/v1/organizations/plugin_marketplaces/`. If nothing could be validated, the code is in `manifest_error_code`. Each `plugin_errors` entry has an `error_code`, and so does each warning inside `plugin_warnings`. An error entry looks like this:

```json
{
  "name": "deploy-helper",
  "error": "The plugin has a top-level bin/ directory.",
  "error_code": "marketplace_sync_bin_directory_not_allowed"
}
```

For a plugin with several problems, `error_code` holds only the first problem's code, while `error` joins all the messages. The dashboard should group by `error_code` and display `error` in full so that nothing is hidden.